Following ordinary REST habits, a developer at a bicycle parts importer has his Claude prompt filter answer with status 403 and `{"action": "deny"}` whenever a rule fires. The blocks behave inconsistently with what he intended, and his explanations never appear.

Inference hooks (Claude Enterprise organizations only) expect both outcomes as HTTP 200 with a JSON body. The required `action` field carries the decision and takes `"allow"` or `"deny"`:

```json
{
  "action": "deny"
}
```

A non-200 status is a webhook failure, not a deny, whatever its body says. So is a body that can't be parsed, and so is any other `action` value. In those cases no verdict counts, and the organization's failure handling setting determines whether the request is blocked or proceeds without inspection. Changing the 403 to a 200 makes his rejection an actual verdict.